A self-hosted Claude Managed Agents server can install on Kubernetes without trouble and still reject `helm upgrade` afterward, even for a simple settings change. The `cma-server` chart behaves this way when its values file doesn't state the release version. To keep upgrades possible, put the version that your images are tagged with at the top level of `cma-server-values.yaml` before installing. The key is `release`, so images tagged `1.2.3` call for `release: 1.2.3`.